Structured outputs, a Claude API feature, return response text that is JSON matching the schema you supply. For JSON from Claude Sonnet 5.5, use them wherever they are available, because nothing has to be extracted from surrounding prose. There is a cost on multistep problems. The visible text has room only for the JSON, which leaves thinking as the one place where Claude Sonnet 5.5 can work a problem out. If it answers without thinking, results on tasks such as totals, rule checks and rankings can be less accurate.